An academic support counselor at a law school meets two students on the same afternoon. One has an exam in ten weeks, the other in three, and she wants to know whether a planning tool will treat them differently.

It will, if they use the study-plan skill in the Law Student plugin from Anthropic's claude-for-legal repository. When building a schedule, the skill first calculates weeks-to-exam from today's date. An exam 4 or more weeks away gets normal mode, which divides the time into learning, drilling and review phases. An exam less than 4 weeks away gets cram mode, which puts high-yield topics ahead of full coverage. Her ten-week student therefore lands in normal mode and her three-week student in cram mode. A student further out can also force cram mode by running `/law-student:study-plan --cram`.